**Worked example: assigning reviewers for a system called `billing`**

Suppose a team uses the Code Modernization plugin for Claude Code on a legacy system it labels `billing`. The plugin produces a series of files, and its README suggests a reviewer for each. Following those suggestions, the team assigns the work this way.

**Readiness.** The person who owns the `billing` build reads `PREFLIGHT.md`, checking the five answers given during preflight, the scope boundary and the build checks.

**Overview.** `ASSESSMENT.md` and `REPORT.html`, the one-page report of everything found so far, are handed to the engineering lead or the sponsor.

**Structure.** Engineers familiar with the system look over `topology.json` and `TOPOLOGY.html`.

**Rules.** For `BUSINESS_RULES.md`, followed by the `modernize-review` command, the team finds a business expert for each domain. Each expert takes the P0 (critical) rules and the closing question list first. The experts see one rule per business decision, not one per code branch, each under a heading of the form `### RULE-NNN: <name>`. Because a model does the extraction, a second run on `billing` could find different rules, so the team handles the file as the README directs: as reviewed output, not as a deterministic build artifact.

**Plan.** The approver receives `MODERNIZATION_BRIEF.md` and steers execution by editing that file.

**Proof.** Both the approver and a second engineer review `VERIFICATION.md` and sign it.

**Security.** A security engineer reviews `SECURITY_FINDINGS.md` together with the patch, and is the one who applies the patch.